**`setting_sources=[]` in the Python Claude Agent SDK**

`setting_sources=[]` runs a Python Claude Agent SDK agent isolated from filesystem settings, and it corresponds to `settingSources: []` in TypeScript. Version matters here: Python SDK 0.1.59 and earlier treated an empty list exactly like an omitted option, so upgrade past 0.1.59 before depending on it. Some inputs are also read even when the list is empty.

```python
from claude_agent_sdk import query, ClaudeAgentOptions
import asyncio


async def main():
    async for message in query(
        prompt="Hello",
        options=ClaudeAgentOptions(setting_sources=[]),
    ):
        print(message)


asyncio.run(main())
```